To keep the history tidy, the author of a home-energy advisor copies only the visible text of Claude's reply into the next request, then sends each meter reading as a separate message. That isn't the shape to use for a manual tool-use loop, the cycle in which Claude requests app functions and the app returns their results.

With the Anthropic Java SDK's beta messages API, every pass adds two things in order. First comes Claude's `BetaMessage` response, unchanged and with any thinking blocks left in. Second comes a single user message containing one `tool_result` for each `tool_use` block. Then the request goes out again:

```java
createParamsBuilder
    .addMessage(response)
    .addUserMessageOfContentBlockParams(toolResults);

response = client.beta().messages().create(createParamsBuilder.build());
```

`createParamsBuilder` is the beta `MessageCreateParams.Builder` that started the conversation, and `toolResults` is a `List<BetaContentBlockParam>` holding all the meter readings from that pass together.